Paragliding instructors want their chat assistant to check conditions at a launch site. The current workaround asks Claude to print "WEATHER:" plus a town, which the app then hunts for with string matching.

A client tool, one that the app's code runs, replaces this. It is passed in the `tools` array of a Claude Messages API request and defined by a `name`, a `description` and an `input_schema`. In Python:

```python
weather_tool = {
    "name": "get_weather",
    "description": "Get the current weather in a given location",
    "input_schema": {
        "type": "object",
        "properties": {
            "location": {"type": "string", "description": "City and state"},
        },
        "required": ["location"],
    },
}

response = client.messages.create(
    model="claude-opus-5-6",
    max_tokens=1024,
    tools=[weather_tool],
    messages=[{"role": "user", "content": "What is the weather in Boulder?"}],
)
```

When Claude calls the tool, `stop_reason` is `"tool_use"`, and the `tool_use` block holds the tool's `name` and `input`.